Kenji is a statistician who belongs to both the product team and a smaller pricing project team. Each team has its own shared monthly allowance for Claude, and the product lead wants to know why Kenji's requests keep drawing down her team's money first.

In Claude Enterprise those allowances are pooled group budgets, shared monthly amounts that all members of a group draw from. When a member belongs to more than one pooled group, the largest pool is used first. The product team's pool is the bigger one, so Kenji's usage lands there.

An admin can change this by setting a custom order under Pooled budget priority, for instance placing the pricing project's pool ahead of the product team's. Kenji's requests still count against his own monthly limit too, and he stops when that limit runs out or when every pool he can use is used up.